**`betas` in `anthropic_beta_tunnel`**

`betas` is an optional List of String argument on the `anthropic_beta_tunnel` data source, which represents an MCP tunnel in the Anthropic Terraform provider. Its values are sent in the `anthropic-beta` header. They add to, rather than replace, two other things: `mcp-tunnels-2026-06-22`, which this data source always sends, and the provider's own `betas`. In the example, `"..."` is a placeholder for an extra header value.

```hcl
data "anthropic_beta_tunnel" "example" {
  tunnel_id = "tnl_..."
  betas     = ["..."]
}
```